Three questions come up when risk detection flags an agent in Claude Managed Agents: what the act was, what evidence supports the flag, and how to fix the problem. Expanding the finding answers each one under its own heading. The act is described under **What Claude found**, the evidence sits under **From the transcript**, and the recommended fix appears under **What to do**.